**Renewing the Agent Proxy's listener certificate**

You can't renew the listener certificate of a Claude Code self-hosted Agent Proxy by itself. The certificate authority (CA) script removes the key of the serving CA, so a renewal brings a new serving CA with it. Point the script's `DEST` variable at a new folder and take three files from the result: `tls.crt`, `tls.key`, and `serving-ca.crt`. Private keys remain in that folder, so remove it at the end. The whole procedure is a serving CA replacement.